**Beta `mid-conversation-system-clear-at-2026-08-21`**

`mid-conversation-system-clear-at-2026-08-21` is the beta name that Anthropic's Python quiet-agent example passes in the `betas` list of `client.beta.messages.create` to enable turn-scoped system messages. Such a message is an item in `messages` whose `role` is `"system"` and whose `clear_at` is `"next_user_message"`. Claude gets its instruction only until the next user message arrives.

```python
client = anthropic.Anthropic()
messages = [{"role": "user", "content": "Find out why app.py fails at startup."}]
# After the tool results, the loop appends:
reminder = {
    "role": "system",
    "content": "Say in a few words what you're doing, then continue.",
    "clear_at": "next_user_message",
}
# Requests include betas=["mid-conversation-system-clear-at-2026-08-21"]
```